`sts:AssumeRole` and `sts:SetSourceIdentity` are the calls that Anthropic makes into a customer-owned storage setup on Amazon S3 for Enterprise Frontier Safeguards (EFS), which is in beta. They go only to that setup's roles, in the AWS account holding the bucket, and the setup files permit Anthropic's callers nothing more. After those calls, Anthropic's work in Amazon S3 and AWS KMS runs as the setup's roles, which are principals in your AWS account.